**Everyone says AI is shrinking demand for engineers and consultants. Presumably Quantium is seeing that too?**

Quantium reported the opposite. Justin Spratt, its Executive, AI Partnerships, told Anthropic that demand for AI-native engineers, and for the consultants who can pair with them, was "increasing, not decreasing." He said traditional software engineering was giving way to AI-native engineering, in which engineers can spec, build and deploy agents in days. Spratt did acknowledge a workforce-retooling challenge for firms. In Quantium's view, consulting firms and systems integrators still needed significant skills uplift before they could build full agentic workloads.